# Anatomy of a browser tool use block in the Claude beta Messages API

The beta reference for Claude's Messages API (`/v1/messages`) describes a toolset named `browser`. A call to one of its tools is represented as a tool use block, and each tool has a block type of its own. Examples include `BetaBrowserListTabsToolUseBlock`, `BetaBrowserMiddleClickToolUseBlock`, `BetaBrowserMouseMoveToolUseBlock`, `BetaBrowserNavigateToolUseBlock`, `BetaBrowserNewTabToolUseBlock` and `BetaBrowserReadConsoleToolUseBlock`. These six types are built from the same six fields.

- `type` is `"tool_use"`, which is also its default.
- `id` is a string that must match `^[a-zA-Z0-9_-]+$`, so it consists of letters, digits, underscores and hyphens.
- `input` holds the tool's own input type.
- `name` is the tool's name, such as `"list_tabs"`.
- `toolset_name` is `"browser"`.
- `caller` is optional.

The `caller` field has the type `BetaToolUseCaller`. It records which party invoked the tool call, and there are two possibilities: the model made the call directly, or a server tool made it on the model's behalf.

Two tools that deal with tabs show how `name` and `input` vary within this frame. A block with `name: "new_tab"` carries a `BetaBrowserNewTabInput`, and the tool opens a new empty tab and returns that tab's tab_id. A block with `name: "list_tabs"` carries a `BetaBrowserListTabsInput`, and the tool reports every open tab along with its tab_id, title and URL. Both blocks still declare `toolset_name: "browser"` and follow the same `id` pattern.